**Worked example: pausing a community skill that has hooks**

A lawyer has installed a community skill through legal-builder-hub, the plugin in Anthropic's claude-for-legal GitHub repository that installs community legal skills. The skill ships hooks (automatic triggers) in `hooks/hooks.json`, and she wants it silent for a while. She runs the plugin's command with that skill's name as the argument:

```
/disable [skill name]
```

1. **Confirmation.** Before any rename, the `disable` skill has Claude show her the paths and wait for an explicit `yes`. She reads them and types `yes`.
2. **Skill file.** `SKILL.md` is renamed `SKILL.md.disabled`, so that Claude stops discovering the skill as active. The skill's files, references, templates and config remain where they were.
3. **Hooks file.** Because this skill has hooks, `hooks/hooks.json` is renamed `hooks.json.disabled` as well, and no automatic triggers fire during the pause. This step would not apply to a skill that shipped no hooks there.
4. **Log entry.** The action is written to `~/.claude/plugins/config/claude-for-legal/legal-builder-hub/install-log.yaml`.

Later she wants the skill back. She runs `/disable` again and gives the same skill name. The workflow in `skill-manager`, the plugin's reference skill for these operations, recognizes that the skill is already disabled and flips the rename back.

The one command therefore works in both directions: on an active community skill it disables, and on a disabled one it re-enables.